**I'm new to Claude Code plugins. When a hook needs to run a script, how do I write the path so it isn't tied to my own machine? Is there an example I can copy from?**

The advanced `enterprise-devops` example in the plugin-structure skill of Anthropic's plugin-dev plugin shows the approach. Its command hooks refer to their scripts through `${CLAUDE_PLUGIN_ROOT}`, which the skill uses for portable path references, followed by the script's location inside the plugin:

```json
"command": "bash ${CLAUDE_PLUGIN_ROOT}/hooks/scripts/security/scan-secrets.sh"
```

The scripts sit under `hooks/scripts/` and are sorted into three subdirectories: `security/`, `quality/` and `workflow/`. So the example's other hooks point to paths such as `hooks/scripts/quality/check-config.sh` and `hooks/scripts/workflow/notify-team.sh`, each written with the same `${CLAUDE_PLUGIN_ROOT}` prefix.